A school's media technician got her copy of a video converter from a local reseller. She now hears that the reseller broke the license terms and lost its rights, and she wonders whether her own permission disappeared with them.

The GNU General Public License v3.0, which the anthropics/skills repository reproduces in THIRD_PARTY_NOTICES.md for FFmpeg 7.0.2, answers this in section 8, "Termination." Terminating one party's rights does not terminate the licenses of parties who received copies or rights from that party under the License, so the technician's license survives.

The reseller's position is different. If its rights have been terminated and not permanently reinstated, it does not qualify to receive new licenses for the same material under section 10, the provision that gives each recipient a license automatically. Obtaining a fresh copy therefore does not give the reseller a new license.